The history tab of the Claude Console's Workload identity page, `platform.claude.com/keys/workload-identity?tab=history`, is where you diagnose a rejected Workload Identity Federation (WIF) exchange. WIF lets a GitHub Actions job trade GitHub's identity token for a short-lived Anthropic access token to call the Claude API. If that trade is denied, the job receives only a `401` `authentication_error` with the fixed text `Authentication failed`, regardless of which check rejected it. The attempt's entry on the history tab shows the deny reason in most cases, though not in every case.